Reviewing a Windows tool for her team, a security reviewer named Ilse notices something odd. The tool warns that a protected folder is readable through a permission it wrote earlier, and then starts the restricted session anyway. She asks why it does not refuse.

The behaviour is deliberate in Anthropic Sandbox Runtime (srt), whose Windows support is in alpha. The case concerns an object whose access list can no longer be written. According to the srt README, "refusing every session over an object you cannot change would cost the sandbox and close nothing", so the session still starts. Ilse's second idea, a deny added for each command, cannot help either, because that deny would have to be written to the same access list. The path is reported among `unprotected` items, and its `reason` gives a removal command for the object's owner or an elevated prompt.